**Q: Admin question on Claude Code plugins: how do we decide which channel plugins may push messages, and how do we get our mods to run after the ones users install?**

Use one key for each. `allowedChannelPlugins` replaces the default allowlist of channel plugins that can push messages. Because it replaces the default list rather than adding to it, include every plugin you want allowed. The key is managed-only, so it goes in the settings your organization deploys.

`appendPlugins` handles ordering: it runs your organization's mods after every mod a user installs. Its scope is `User or managed`, so it can go in `~/.claude/settings.json` or in managed settings, but not in project or local settings files.